Changing where a Claude Platform workspace may run inference, and which geography it falls back to, can be done without code. Two dropdown menus handle it, **Allowed** and **Default**, both under **Inference geo**. They appear after choosing a workspace on the Claude Console's Data residency page at `platform.claude.com/data-controls/residency`. The edit is finished with **Save** followed by **Confirm**. A user who finds those menus disabled or absent may lack a role with that permission and should ask an organization admin.